Keeping idle sessions that a deletion hold had protected takes two ordered steps in third-party (3P) deployments of Claude Desktop. First, raise all three retention periods to 3650 days wherever they are set, including every per-group policy that sets any of them. Second, wait for devices to receive the new periods before deleting the old key. Claude Desktop v4.16336.0 (2026-11-03) announced permanent deletion of those sessions from 12:00 PM PT on December 17, 2026, the moment the app would begin ignoring Suspend session deletion, `sessionRetentionHold`.